**Validation failures in MCP logging and sampling**

Logging and sampling are both marked deprecated in Model Context Protocol (MCP) version 2026-07-28, yet the schema still assigns an error to their validation failures. An invalid log level triggers it in logging. In sampling there are two triggers: a missing tool result, and tool results that are mixed with other content. All three situations are answered with JSON-RPC code `-32602`, known in the schema as `InvalidParamsError`.